**Q: There are so many possible metrics for agentic coding. If I only get one sentence with my execs, what kind of evidence is most convincing?**

Anthropic's guide "Scaling agentic coding across your organization" ends its chapter on measuring ROI (return on investment) by suggesting that the most compelling metric might be the simplest one. It illustrates the idea with an example statement: "This task used to take our team a week. Now one engineer completes it in half a day." The statement is an illustration of a plain before-and-after comparison for a single task, covering both the time taken and the people involved. The guide offers this after listing six team-level measures and the Activity Metrics tracking built into Claude Code.